**`max_tokens` exists in two places when a request uses the advisor**

In a Messages API request with the beta advisor tool, `max_tokens` can appear at the top level and inside the `advisor_20260301` tool definition. The top-level field does not bound the advisor model, the stronger model that the executor consults for guidance. Only the field in the tool definition puts a hard limit on advisor output, which is the largest driver of advisor cost. Managed Agents differs: there the advisor is configured with `advisor` in the agent's `multiagent` block, and that setting has no `max_tokens` option.